For next quarter's forecast, finance analyst Renée needs to know what reusing a long product manual across Claude API requests will cost. Her spreadsheet has a single cell labeled "discount on repeated text", and one cell won't be enough.

The feature is prompt caching, in which the API stores the start of a request, through a block marked `cache_control`, and later requests read it back. Writing and reading are priced differently. A cache write costs 25% more than normal input. The price of a cache read differs by model:

- It is 10% of the normal price on most models.
- It is 5% on Claude Opus 5.5 and Claude Sonnet 5.5.
- It is 2.5% on Claude Fable 5.2 and Claude Fable 5.1.

Renée needs a row for writes and a row for reads, with the read rate set to match the model that the engineering team actually calls.